Whenever Ingrid's Rust chatbot for a ferry operator hits an error, `main` returns early and the shutdown code at the bottom never runs. She has started pasting a shutdown call before every possible exit.

One call is enough with the pattern used by the Rust client in the Model Context Protocol (MCP) tutorial "Build an MCP client". Connecting and chatting run inside an `async` block whose outcome is stored. Then `cleanup`, which stops the MCP session and the server's child process, runs. Errors are propagated last. Shown here without the API key check:

```rust
let result = async {
    client.connect_to_server(&server_args).await?;
    client.chat_loop().await
}
.await;

let cleanup_result = client.cleanup().await;

result?;
cleanup_result?;

Ok(())
```

A `?` inside the block ends only the block, so a failed connection or chat still reaches `client.cleanup().await` before the program exits.